**Q: The Go import for Claude ends in `/v2`. Do I call it `v2.NewClient()` in my code? And what else gets imported?**

You write `anthropic.NewClient()`, because `github.com/anthropics/anthropic-sdk-go/v2` is referred to as `anthropic` in code. The Claude API Go quickstart starts a module with `go mod init claude-quickstart` and imports that path along with `context`, `fmt` and `log`. `client.Messages.New` returns `message, err`, and the program stops with `log.Fatal(err)` when `err != nil`:

```go
package main

import (
	"context"
	"fmt"
	"log"

	"github.com/anthropics/anthropic-sdk-go/v2"
)

func main() {
	client := anthropic.NewClient()

	message, err := client.Messages.New(context.Background(), anthropic.MessageNewParams{
		Model:     anthropic.ModelClaudeOpus5_6,
		MaxTokens: 1000,
		Messages: []anthropic.MessageParam{
			anthropic.NewUserMessage(anthropic.NewTextBlock("What is a goroutine?")),
		},
	})
	if err != nil {
		log.Fatal(err)
	}

	for _, block := range message.Content {
		if textBlock, ok := block.AsAny().(anthropic.TextBlock); ok {
			fmt.Println(textBlock.Text)
		}
	}
}
```